Someone who wants Claude to connect to a Kubernetes cluster and manage it needs a server that gives Claude tools for the job. The Claude plugin marketplace on claude.com lists one that interacts with clusters by way of kubectl, the Kubernetes command-line program. It is an MCP server, meaning a server that supplies tools for Claude to use, and it appears under the name Kubernetes MCP Server.